"Quick Probes" is step 6 of the Meeting SDK Windows runbook in the Zoom plugin, a partner-built Claude plugin. It names three short tests for a Zoom Meeting SDK app. Initialization and authentication must succeed before any attempt to join or start a meeting. The join/start flow must complete once on the target platform without stale state. The core media controls, which are audio, video and share, must respond to the expected events.